**Empty `content` or an error from an automatically resumed turn**

Code that calls the Claude SDK with automatic resuming may receive a message whose `content` is empty. This can happen when the turn hit the limit you set or came back without a resumption token. The SDK hands over the turn in its current state, and a block that was left unfinished is found in `incomplete_content`. A failed resuming request ends differently: the call gives back the error without a token, which leaves nothing to resume from, and the turn has to be started over. Both outcomes belong to the Resumable Messages beta.